Thinking that never appears in a response still consumes token allowance on Claude Sonnet 5.5, and the allowance it draws from is `max_tokens`. An integration that sized this limit for requests without thinking risks truncated replies, so the value should cover both thinking and the expected answer. The largest value the model supports is 128,000. Agentic coding workloads should use that maximum and receive the response by streaming.